**Worked example: from values notes to 4D tags**

A middle school science teacher is taking Claude Academy's AI Fluency for K-12 Educators course and building his context document, the short write-up that tells AI who he is. The exercise opens with roughly 5 minutes of writing in his own notes, before any conversation with AI. He answers four prompts:

- **What students should become because of his teaching:** independent thinkers.
- **His most ambitious classroom goal:** every student designs an experiment of their own.
- **The goal that careless AI use could undermine:** independent thinking.
- **One way AI might free up time for higher-impact work:** drafting routine handouts so that he can spend more time with lab groups.

After AI has interviewed him and synthesized the document, he reaches the final step, which is tagging it to the 4Ds of the AI Fluency Framework. He skims the text and marks which values, concerns or goals map to Delegation, Description, Discernment or Diligence.

The line about routine handouts gets a Delegation tag. Delegation is the decision about what humans should do and what AI should do, and the line assigns drafting to AI while keeping lab coaching for himself. His worry about undermining independent thinking gets a Diligence tag, because Diligence means taking responsibility for how one uses AI, and careless use is what he is guarding against.

Both tags come from the Delegation-Diligence loop. He continues through the rest of the document, looking for lines that fit Description or Discernment, and then notes which competency showed up most.